A thread in Claude Managed Agents (beta) with async tools may not be permitted to run, or may not be permitted to use its model. If that produces a `session.error` event with `retry_status` of type `exhausted`, the thread loses its scripts: the server ends them and closes their calls by writing results with `is_error` set to `true`. Most stops would leave scripts open, but this `exhausted` error falls among the errors that aren't stops.